Deepak maintains a large backend service, and he used to sit idle while Claude Code worked through a long investigation, or open a second terminal to keep himself busy. Two Claude Code releases in December 2025 addressed that waiting. Version 2.0.60, dated December 6, 2025, added background agent support: agents run in the background while you work. Four days later, version 2.0.64 (December 10, 2025) let both agents and bash commands run asynchronously and send messages to wake up the main agent, the one Deepak talks to. With these releases, a slow search handed to an agent, or a lengthy shell command such as a test run, could proceed while Deepak kept working in the session, and its message could wake the main agent up.